nf-core/rnaseq has its own reference page in the nextflow-development skill, which belongs to the Bio-Research plugin in Anthropic's knowledge-work-plugins GitHub repository. The page is pinned to version 3.22.2 of the pipeline, and its run commands carry that version as `-r 3.22.2`. It also includes a note on upgrades: before moving to a new version, check the pipeline's GitHub releases page at https://github.com/nf-core/rnaseq/releases for breaking changes, and update the version number in the commands.